**Fitting a domain to the commerce schema without changing it**

A store may need search dimensions particular to its domain, prices that vary by request, date, or account, or several sellers for one item. None of these changes the schema of the anthropics/commerce-agents packages. With multiple sellers, the backend answers with the offer it would actually sell. A variable price explains its context in `Product.attributes`. Extra search dimensions are described in `domain_search_notes` and carried in `SearchFilters.attributes`. These placements are rules for code generated by `/scaffold-commerce-agent` in the commerce-builder plugin.